A coffee roastery's Python script asks `claude-opus-5-6` for a barista handbook too long for one request. The owner is happy for it to continue on its own but wants a ceiling on follow-up requests, since the API bills each one.

Resumable Messages, in beta on the Claude API, let one assistant turn pause and finish in later requests. In the Anthropic Python SDK, `BetaAutoResumeMiddleware` resumes automatically, and its `max_resumes` argument caps the resuming requests per turn:

```python
from anthropic import Anthropic, BetaAutoResumeMiddleware

client = Anthropic(middleware=[BetaAutoResumeMiddleware(max_resumes=3)])

with client.beta.messages.stream(
    model="claude-opus-5-6",
    max_tokens=32768,
    messages=[{"role": "user", "content": "Write a 20,000-word barista handbook."}],
) as stream:
    response = stream.get_final_message()

print(response.stop_details)
```

Here a turn gets at most three resuming requests. `stream.get_final_message()` returns the combined output as one response. The handbook may be unfinished if the cap is hit or no token is issued, so the script should check the response.